Meeting notes written as bullet points may not divide well into sentences, and you might want each bullet to be the unit Claude cites. Sent as plain text or PDF, the notes would be split into sentences by the Claude API automatically. Transcripts raise the same need for control over citable units. For such material, the citations feature accepts blocks that you define and does not split them further; the format is called a custom content document.